Streamlining tasks such as copywriting or brainstorming is probably the only use most marketers see for AI, according to one practitioner, who argued that they have not really worked out where tools like Claude could be truly embedded in their workflow. That assessment came from Austin Lau, the Anthropic growth marketer who built ad workflows with Claude Code, and it was published in Anthropic's January 26, 2026 article on its Growth Marketing team.